**If I upload a custom Agent Skill, who can use it and what is its ID?**

*I expected to refer to my own Skill by a short name, the way `pdf` works, and I assumed other Claude API users could then find it.*

Neither assumption holds. A custom Agent Skill is private to your workspace, unlike Anthropic's pre-built Skills, which all users can access. Its ID is also generated, and it looks like `skill_01AbCdEfGhIjKlMnOpQrStUv`. You upload and manage custom Skills through the Skills API. To use one in a Messages API request that includes the code execution tool, give it the `type` value `custom` in the `skills` list of `container`:

```python
{"type": "custom", "skill_id": "skill_01AbCdEfGhIjKlMnOpQrStUv"}
```